An in-house lawyer at a software firm is marking up a partner's NDA, and one paragraph is so far from her team's position that the edits have become a tangle of strikes and insertions. She asks whether starting that paragraph over is ever acceptable.

The nda-review skill in Anthropic's commercial-legal plugin (anthropics/claude-for-legal) allows it under one condition. Claude is told to replace a whole clause only when the counterparty's version is so far from the team's position that surgical edits would be harder to read than a fresh draft.

The replacement must also be disclosed in the transmittal, the note that accompanies the redline. The skill's sample wording is: "We've replaced §8.2 rather than marking it up because the changes were extensive. Happy to walk you through the delta." In every other case, the default remains the smallest edit that reaches the playbook position.